In a Python service built on Flask, checking a Claude Managed Agents (beta) webhook starts outside the code: run `pip install "anthropic[webhooks]"` and put the endpoint's `whsec_` signing secret in `ANTHROPIC_WEBHOOK_SIGNING_KEY`. The client created by `anthropic.Anthropic()` picks the secret up from there. Inside the route, hand the request body as text and the headers as a dict to `client.beta.webhooks.unwrap()`, returning 400 when the signature is bad or the payload is stale.

```python
from flask import Flask, request
import anthropic
import standardwebhooks

client = anthropic.Anthropic()
app = Flask(__name__)


@app.route("/webhook", methods=["POST"])
def webhook():
    try:
        event = client.beta.webhooks.unwrap(
            request.get_data(as_text=True),
            headers=dict(request.headers),
        )
    except standardwebhooks.WebhookVerificationError:
        return "invalid signature", 400

    if event.data.type == "session.status_idled":
        print("session idled:", event.data.id)
    return "", 200
```